**Modeling stock trades extracted from an image**

One fund name with a list of trades beneath it is the shape that the March 2024 Claude Cookbook LlamaIndex multi-modal example wants Claude to extract from a screenshot. Each trade has three strings (direction, ticker, company), an integer share count and a float for its percentage of the ETF. In Python this becomes nested Pydantic models:

```python
from pydantic import BaseModel

class TickerInfo(BaseModel):
    """List of ticker info."""
    direction: str
    ticker: str
    company: str
    shares_traded: int
    percent_of_total_etf: float

class TickerList(BaseModel):
    """List of stock tickers."""
    fund: str
    tickers: list[TickerInfo]
```

The inner class is `TickerInfo`, and the outer one is `TickerList`.